An infrastructure team is trying several stronger models as guides for their deployment-script agent. Some runs log readable plans and others log an opaque string, and they want to know in advance which to expect. With the advisor tool in the Claude Messages API (beta header `advisor-tool-2026-03-01`), the format follows from the advisor model, the one named in the tool's `model` field.

Five models return plaintext as an `advisor_result`, with the advice in `text`: Claude Opus 4.8, Claude Opus 4.7, Claude Opus 4.6, Claude Sonnet 5 and Claude Sonnet 4.6. Every other advisor model, `claude-opus-5-6` for example, returns an `advisor_redacted_result` whose advice is encrypted in `encrypted_content`. The team can keep that list of five in their test harness and expect encryption for anything outside it. The executor, the model writing the scripts, can use the advice in both cases.